**Matched text and trace data with guardrail tracing on**

Turning on Amazon Bedrock guardrail tracing in the Claude apps gateway doesn't send Bedrock's trace data to developers. The gateway strips that data out of every reply, streamed and non-streamed alike. Operators reading the audit log see which filters fired, yet they won't find the text that triggered a filter, since Bedrock's `match` field and any other matched text are excluded. This applies to the `guardrail.trace` event, which a gateway on Claude Code v2.1.314 or later writes for Bedrock upstreams set with `guardrail_trace: true`.